The maintainer of a document-review tool built on Claude Fable 5.1 added the `thinking-binding-controls-2026-08-01` beta header to her test run. Answer quality looked the same as before, so she is ready to report that losing earlier reasoning costs nothing.

Her run did not measure that. Preserved thinking is the Claude API's check that the conversation before a replayed `thinking` block is unchanged, and the header alone does not turn its enforcement on or alter what the model receives. On her error-free requests, blocks that failed the check still reached the model. The per-request opt-in is the `prefix_mismatch_behavior` field, sent along with the header:

```json
"thinking": {"type": "adaptive", "block_binding": {"prefix_mismatch_behavior": "drop_block"}}
```

With the field set to `drop_block`, reasoning after an edit point is really removed. Rerunning the test this way shows what enforcement costs her tool.